`BetaManagedAgentsWebFetchURLSources` is an object in the Claude Managed Agents beta API that states which sources contribute URLs the `web_fetch` tool may fetch. Its keys can be null. A null key was not set, and it allows every URL from the source it stands for. Null therefore should not be read as a block on that source.